At a publishing house, a developer wants Claude to search the internal style guide and the archive index. She pastes full addresses from her browser into the configuration, paths included, and labels one entry `Style_Guide`.

For an MCP tunnel in Claude Enterprise, these entries are routes: names paired with the internal URLs of servers. The tunnel stack needs one route at minimum, and her draft breaks two rules. A route name may contain lowercase letters, digits, and hyphens, so `style-guide` works. The internal URL takes the form `scheme://host:port` and carries no path.

With Helm, routes go in `values.yaml`:

```yaml
gateway:
  config:
    routes:
      style-guide: http://docs-mcp.example.corp:8080
      search: http://10.0.12.7:9000
```

If she points a route at an `https://` URL, she must also supply one of two proxy settings: `include_system_cas`, or a mounted `ca_file`.